**Q: Our code already appends `tool_addition` and `tool_removal` blocks by hand. Can we start calling the runner's `addTools()` and `removeTools()` on top of that?**

Not for the same tool. The `BetaToolRunner` in the Anthropic TypeScript SDK has `addTools()` and `removeTools()`, which send tool changes as messages for you under the `inline-tools-2026-09-15` beta. Appending `tool_addition` / `tool_removal` blocks yourself is the manual route. For a given tool, use either the methods or your own blocks, not both.

If your code adds a `query_database` tool through a block it appends, keep managing that tool with blocks, or move it over entirely to the two methods. When you use the methods, pass `betas: ['inline-tools-2026-09-15']`, since the runner doesn't add it.